**Q: Why would Anthropic drop a prompt injection test that its models passed perfectly?**

Anthropic said the test was saturated. The evaluation in question was its initial one, first developed when the Claude in Chrome pilot was released, which tested resilience against prompt injection (malicious instructions hidden in web content). Anthropic reported on August 26, 2026 that no attack in it succeeded against Claude Fable 5, Claude Opus 5 or Claude Sonnet 5 in the Claude Cowork harness, even without the probes that scan content and the classifiers that check actions. Taking the 0% success rate as evidence of saturation, Anthropic retired the evaluation. Its current evaluation at that date used stronger attacks sourced by professional red-teamers.